Dolly CTO Owen Morgan gave two quality reasons for the education company's choice of Claude. The first was feedback: he said Claude consistently delivers the clear, constructive feedback that teachers would write themselves, which is encouraging, academically appropriate and focused on helping students improve. The second was structured outputs, where he said Claude's accuracy surpassed that of other models in Dolly's own evaluations. Anthropic's Dolly case study does not identify the Claude model version evaluated.